The IronFlock connector for Claude supports configuration, machine interaction and planning tasks. Users can configure alarms and automated data transformations. They can interact with connected machines through application-specific tools. The connector also lets them discover industrial IoT applications and estimate what deploying them would cost.